Diego is on call for a travel startup. An alert shows a long string from a service he didn't write, `error_max_structured_output_retries`, and he has to explain it in the incident channel.

The service uses the Claude Agent SDK with structured outputs, meaning the agent's final answer must be JSON that matches a JSON Schema. The SDK validates the answer and re-prompts on a mismatch. When a run ends, the result message has a `subtype` field, and this value says that several attempts were made and no valid output was left at the end. It covers two situations: attempts that failed validation, or a model fallback that retracted an output with no successful retry after it. Diego can report that the run produced an error instead of structured data, then check the `errors` list on that result message to say which of the two occurred.